**Q: Our team works on Linux. I'm guessing the computer-use-best-practices demo in Anthropic's claude-quickstarts repo only runs on Macs, so it won't help us directly. Is that right?**

Yes. The computer-use-best-practices quickstart in anthropics/claude-quickstarts targets macOS only. It is a focused, pedagogical demo of Claude computer use that runs locally on the Mac, with no Docker involved. Its README names three parts that are Mac-specific: the key handling, the `pyautogui` backend and `sandbox-exec`, which the demo uses to sandbox its `bash` and `python` tools. The README also states that a containerized or Linux variant is out of scope for this quickstart.